**Q: Our policy team sent over one new sentence. In the Claude Cookbook moderation pipeline, do I just open the rules JSON and paste the new rule in?**

No. The Claude Cookbook guide "Content policy enforcement with Claude" (published August 13, 2026) treats rulesets as versioned artifacts. A ruleset is the JSON document of rules that Claude compiles from written policy and that a deterministic engine, which never calls a model, evaluates. When a plain-English sentence arrives, the Python function `compile_single_rule` compiles it against the schema and validates the result. The additions are then appended as a new version of the ruleset. The existing ruleset is never edited in place. In the notebook, the original stays in `active`, and the combined result goes into a separate document named `active_v2`.